A cloud engineer at a travel company already has Claude model access enabled in the company's AWS account and wants staff in Word to reach it with their Microsoft work logins, with nothing in between. The Bedrock direct path of the Claude for M365 add-in does this: it authenticates via Microsoft Entra ID and calls Amazon Bedrock directly.

On top of the domains that every third-party (3P) deployment requires, he opens two more:

```
sts.amazonaws.com
bedrock-runtime.<region>.amazonaws.com
```

At the first, AWS STS exchanges the Entra ID token for temporary Bedrock credentials. The second is the inference endpoint, with `<region>` replaced by the configured AWS region. Bedrock direct does not support AWS GovCloud (US) regions. Had the company chosen the LLM gateway path instead, he would allow its own LLM gateway URL for inference.